**Checking a deployment target for on-demand tool loading**

The choice between InvokeModel and Converse matters for anyone on Amazon Bedrock's bedrock-runtime, since only InvokeModel supports having Claude search a tool catalog. Beyond that restriction, the capability is stable on Microsoft Foundry, Claude Platform on AWS, Amazon Bedrock, the Claude API, and Claude Models on Google Cloud in its Google managed and Anthropic managed forms. The capability in question is the tool search tool.